**Out of ideas for cutting Claude API latency**

*We've worked through caching, streaming and prompt trimming. Where would newer options even be listed, and what do we do with one we find?*

Scan two places: the Claude Platform release notes, reading the entries dated since the model your code runs now was released, and the features overview. Note which pages and which span of dates you covered.

For each find, read its own page and classify it by what it changes:

- **Request and display setting:** shortens the wait, or its visible part, without changing what the model can do.
- **Loop and output change:** alters what the model sees or writes.
- **Tradeoff:** exchanges dollars, capability or answers for seconds.

Whatever its kind, it faces the same eval as the levers you already tried.